With a stack of blank index cards beside him, Tomás is about to copy a neat rule statement out of a practice answer and memorize it. He got it from the bar-prep-questions skill in the law-student plugin of Anthropic's claude-for-legal repository. The bottom of that answer tells him to check first. Each multiple-choice (MBE) explanation the skill produces ends with a "Citation check" stating that the rules and any cases cited "were generated by an AI model and have not been verified." The note gives its reason: "AI-generated rule statements are sometimes wrong on elements or confused across jurisdictions." Before committing the rule to memory for the bar, Tomás should compare it with his prep course outline or a source specific to his jurisdiction.